**Q: A skill in the Zoom Plugin for Claude keeps talking about connectors, but I haven't connected any, and honestly I don't know which one I'd need. Am I stuck?**

No. The CONNECTORS.md file of the partner-built Zoom Plugin, in Anthropic's `knowledge-work-plugins` repository, covers both situations. If a command or skill mentions connectors and none are connected, it says to continue in standalone mode using the reference docs. Standalone mode means Claude works from the Zoom skills and reference material bundled with the plugin. For anyone unsure which connector is relevant, the file says to start with `/setup-zoom-mcp`. The connectors in question are the three bundled MCP servers: `zoom-mcp`, `zoom-docs-mcp`, and `zoom-whiteboard-mcp`.